Mei often leaves Claude Code working while she reviews designs elsewhere. Coming back, she scrolls around guessing how long the job took, and she wishes a short note sat right beneath the reply.

A Claude Code mod can print that note from a `turn.complete` hook. A hook is a JavaScript handler for a named event, and `turn.complete` fires when a turn, everything Claude does for one prompt, has ended. In the main conversation, returning an object with a `text` field, such as `{ text: 'Done in 12 seconds' }`, shows that line under the answer.

```javascript
on('turn.complete', async ($, e, next) => {
  if (e.agentId) return next(e)
  return { text: 'Done in ' + Math.round(e.durationMs / 1000) + ' seconds' }
})
```

`e.durationMs` holds how long the turn took. Subagents' turns fire the event with `e.agentId` set, so the hook passes those along unchanged.